**Saving only the summary text to my database**

*The thing Claude returns after compaction has readable text and a long opaque string. My schema has one text column. Can I store the text, trim it a bit, and discard the string?*

No: store the whole block untouched. On-demand compaction, the Claude Platform beta (header `compact-2026-09-04`) that summarizes a conversation on request, returns a block with three fields:

```json
{
  "type": "compaction",
  "content": "Summary of the conversation: ...",
  "signature": "EuYBCkQY..."
}
```

`content` is the summary, which you are free to read, and the opaque string is the `signature`. Future requests must carry this block exactly as the API returned it, so trimming the text and dropping the signature are both ruled out. Persist all three fields so that you can resend the block unchanged.